Sliders to move, points to drag, buttons to press and sometimes sound to hear can all appear directly in a conversation with Claude. They belong to Claude's inline visuals, a beta feature on every plan that works in the desktop apps and on claude.ai web but not yet on mobile. What the feature produces is a diagram, a chart or a tool, often an interactive one, so it should not be mistaken for an image generator.